The `package_skill.py` script described in the skill-creator guide (plugin-dev plugin, anthropics/claude-plugins-official) packages a skill if the skill passes the script's automatic validation. A skill is a folder with a SKILL.md file and optional resources that extend Claude's capabilities.

```bash
scripts/package_skill.py <path/to/skill-folder>
```

After validation succeeds, the script creates a zip file named after the skill, such as `my-skill.zip`. That archive includes all files and maintains the proper directory structure for distribution.